**`claude self-hosted-runner`**

`claude self-hosted-runner` starts a runner process. The runner registers the current machine or container with a self-hosted environment and hosts Claude Code cloud sessions on the organization's own infrastructure. Claude Code v2.1.224 or later is required. Three subcommands support operators:

- `claude self-hosted-runner setup` gives a guided operator walkthrough.
- `claude self-hosted-runner doctor` diagnoses a deployed runner.
- `claude self-hosted-runner orchestrator` spawns on-demand runners.